`Anthropic.RateLimitError` tells a TypeScript program that the Claude API has rate limited it and that the call should be retried later. Two sibling classes in `@anthropic-ai/sdk` cover other cases: `Anthropic.BadRequestError` marks a bad request, and `Anthropic.AuthenticationError` marks an invalid API key. Each of these extends `Anthropic.APIError`, the shared parent class, which carries a typed `status` field.

```typescript
function label(error: unknown): string {
  if (error instanceof Anthropic.RateLimitError) return "retry later";
  if (error instanceof Anthropic.BadRequestError) return "bad request";
  if (error instanceof Anthropic.AuthenticationError) return "invalid API key";
  if (error instanceof Anthropic.APIError) return `status ${error.status}`;
  return "not an API error";
}
```